`cleanupAfterCommand()` in Anthropic Sandbox Runtime (srt) cleans up after a wrapped command, removing host mount points on Linux, but it must not be called for a wrap that threw an error. Such a wrap has already released everything it held. Calling the function for it anyway causes a sandbox that is still running to lose its mount points.